**People keep telling me to "add a destination" for Claude tracing. Is that just a saved bookmark, or does creating one actually cause something to happen?**

Creating one has a real effect. In Claude Platform's OpenTelemetry feature, a destination is the configuration that tells the Claude API two things: where your observability platform's OTLP endpoint is, and how to authenticate with it. When you add one, Anthropic sends traces of your organization's Claude Platform activity to that third-party OTLP/HTTP endpoint, in accordance with your provider terms and access controls.

Delivery also changes who holds the data. After the traces arrive, the service you chose keeps them outside Anthropic, and that service's retention and access controls apply.